Two departments at a university ask the same developer for assistants built with Claude on Vertex AI. The registrar's course descriptions all follow one template with identical headings. The student union's material is an assortment of newsletters, meeting notes and event write-ups. The developer would like to know whether one way of cutting up the text should serve both.

Both assistants use RAG (Retrieval Augmented Generation), where documents are split into chunks that are retrieved into prompts, and the choice of chunking strategy depends on the use case. For documents with consistent structure, such as the course descriptions, structure-based chunking gives the cleanest results; it splits on headers, paragraphs or sections. For mixed document types, such as the union's collection, sentence-based chunking often works well; it groups a set number of sentences into each chunk. The developer should test each choice on the real files.